**Briefing: Search Benchmark Gains From Giving Claude More Control**

**Background.** Anthropic published "Agent Harness Design: 3 Patterns for Harnessing Claude's Intelligence" as a Claude Platform article on April 2, 2026. An agent harness is the software scaffolding that turns a model into a working agent. The article set out three patterns for building applications that keep pace with Claude's evolving intelligence while balancing latency and cost: use what Claude already knows, ask what you can stop doing, and carefully set boundaries with the agent harness. The three results below support the second pattern, and all of them are Anthropic's reported figures.

**Filtering tool outputs.** BrowseComp is a benchmark that tests the ability of agents to browse the web. When Opus 4.6 was given the ability to filter its own tool outputs, its accuracy rose from 45.3% to 61.6%.

**Spawning subagents.** A subagent lets Claude fork into a fresh context window so that work on a specific task is isolated. With Opus 4.6, the ability to spawn subagents improved BrowseComp results by 2.8% over the best single-agent runs.

**Using a memory folder.** With a memory folder, Claude writes context to files and reads those files later as needed. On BrowseComp-Plus, giving Sonnet 4.5 a memory folder lifted accuracy from 60.4% to 67.2%.

**Reading the numbers.** The results involve two models and two benchmark names. Both Opus 4.6 results come from BrowseComp, while the memory folder result comes from BrowseComp-Plus and concerns Sonnet 4.5. The subagent figure is stated as an improvement over the best single-agent runs, whereas the other two are given as before-and-after accuracy scores.